**Can my MCP server just offer UI tools to everyone?**

*My Model Context Protocol server has nice HTML-based tools. Can I register them unconditionally and hope the client copes?*

Check first. SEP-2133, the MCP extensions proposal created 2025-01-21, says servers SHOULD look at the client's capabilities before offering extension-specific features. In TypeScript, the check for the UI extension looks like this:

```typescript
const hasUISupport = clientCapabilities?.extensions?.[
  "io.modelcontextprotocol/ui"
]?.mimeTypes?.includes("text/html;profile=mcp-app");

if (hasUISupport) {
  // Register tools with UI features
} else {
  // Register text-only fallback
}
```

The expression reads the `extensions` map that the client sent in its `initialize` request and looks for the MIME type in the UI extension's settings. Clients lacking it get text-only tools. The SEP is Final and historical; the current MCP specification holds today's requirements.